**Referring to a server's tool by its bare name**

If a Model Context Protocol (MCP) server reports a tool as `add_issue_comment`, that bare string is how Claude Managed Agents (beta) identifies the tool in per-tool settings. Next to this `name`, only `enabled` and `permission_policy` may be set. Such per-tool items form the `configs` array of the `mcp_toolset` entry, which also supports a `default_config` object applied to the server's tools.

```json
{
  "type": "mcp_toolset",
  "mcp_server_name": "github",
  "default_config": { "enabled": false },
  "configs": [{ "name": "add_issue_comment", "enabled": true }]
}
```